# Test plan: exercising a webhook handler without test events

Anthropic offers no test event for key or bucket notifications in organization webhooks (beta, Claude API). This plan feeds hand-written payloads to a Python handler for customer-managed encryption keys (CMEK) and customer-owned storage buckets.

```python
KEY_SEQUENCES = [
    ["external_key.failed", "external_key.recovered"],
    ["external_key.failed", "external_key.failed"],
    ["external_key.recovered"],
    ["external_key.failed"],
]
```

**Cases 1 to 3: ordering.** The first sequence is the ordinary pair. The second and third are also valid, because either event can be missed: a failure might repeat, or a recovery might show up with no earlier failure. The handler must accept all three.

**Case 4: no recovery.** `external_key.recovered` might not arrive. The incident should close when someone validates the key and retests each workspace after the fix. The retest should tolerate a `cmek_key` error that lasts a few minutes past the fix.

**Case 5: a late or absent failure.** Anthropic notices a refusal from your key management service only when a request uses the key. With about one Messages API request a minute in every workspace on the key, `external_key.failed` usually comes within 30 minutes. Less traffic delays it, and no traffic might prevent it. The handler shouldn't discard the event because requests still succeed, which is possible when it arrives.

**Case 6: storage.** Replay `external_storage.failed`, then `external_storage.recovered`. In production, the first means a bucket failed Anthropic's daily check, and the second means it passed a check afterward. Nothing but that check starts them. Before launch, confirm that the organization has organization webhooks turned on, because receiving these events requires it.